The agent-maintained handoff is the primitive in anthropics/cwc-long-running-agents that carries work from one session to the next. The agent writes its own progress notes and commits to git so the following session picks up cleanly. In Claude Code it is implemented by `CLAUDE.md` plus `hooks/commit-on-stop.sh`. Enforcement is by convention, with a hook as backstop. The Agent SDK equivalent is a system prompt combined with a `Stop` callback.